**Q: A colleague showed me the instructions he saved in Claude last week, yet the Compliance API acts as if he has none. His personal account went through a domain claim earlier. Is that related?**

It can be. The beta Claude Compliance API endpoint `GET /v1/compliance/organizations/{org_uuid}/user_preferences`, for Enterprise organizations, withholds both preference values when a member's personal account was subject to a domain claim and the member either chose to start fresh or didn't respond to the claim by its deadline. The two values are the "Instructions for Claude" text and the Cowork "Global instructions" text. Withholding also covers text saved afterward, which would include what he wrote last week. The API treats such a member as having set neither value.